Anthropic's claude-code devcontainer feature, the installer of the Claude Code CLI for dev containers, comes with notes that give a recommended configuration. For most setups, those notes recommend explicitly adding both the Node.js feature and the Claude Code feature in devcontainer.json:

```json
"features": {
    "ghcr.io/devcontainers/features/node:1": {},
    "ghcr.io/anthropics/devcontainer-features/claude-code:1": {}
}
```

The first entry is the Node.js feature, and the second is the Claude Code feature, which requires Node.js and npm in the container.